**If I raise `max_tokens` mid-loop in the Claude Python tool runner, do I have to start appending messages manually?**

No. The Python SDK's beta tool runner offers `set_messages_params()` for adjusting request parameters like `max_tokens` while leaving message history under the runner's control:

```python
for message in runner:
    runner.set_messages_params(lambda params: {**params, "max_tokens": 2048})
```

After this call, the runner continues to append the assistant message and tool result on its own. In Python, `append_messages()` is the method that hands history over to you. Be careful when porting code: in the TypeScript SDK, the similarly named `setMessagesParams()` marks state as modified, and that iteration's assistant message and tool result are dropped.